**Slack's summarization and recap features: time saved**

Slack's summarization and recap features are AI tools powered by Claude models. Summaries condense channels and threads, while recaps give an overview of priority discussions across channels. Anthropic's customer case study on Slack reports that these features saved the average user 97 minutes per week. The figure is an average per user, and it covers summarization and recaps specifically.